**Q: I came across something called hookify among Anthropic's plugins. What does it do?**

Hookify is a plugin in the `plugins` folder of Anthropic's claude-plugins-official repository on GitHub, the folder that holds plugins Anthropic develops and maintains. It creates custom hooks that prevent unwanted behaviors. Each hook comes from a rule that defines patterns to watch for and a message to show when they match.

A rule can originate in two ways. Hookify can analyze conversation patterns to find the unwanted behaviors, or it can work from an explicit instruction that you give it, such as this one:

```bash
/hookify Warn me when I use rm -rf commands
```